The call ended ten minutes ago, and Omar, a renewals manager, has three chores left: thank the customer and confirm next steps by email, tell his team what happened, and bring the CRM up to date. All three come from the same page of notes.

Claude's Sales plugin includes a skill, meaning a saved set of instructions for one task, called `/call-summary`. It works from a call transcript or from call notes, so Omar's typed notes are enough. Once the plugin is added, he can run it in any chat by typing:

```
/call-summary
```

Claude returns three things: a customer follow-up email draft, an internal chat summary, and proposed CRM updates. The email comes as a draft and the CRM updates as proposals.